**From creation to deletion: the life of a Compliance Access Key**

The Claude Compliance API accepts a credential called a Compliance Access Key. The name describes what the key holds. Any key that starts with `sk-ant-api01-` is an Enterprise Admin API key, carrying the scopes (individual permissions such as `read:compliance_activities`) that were selected when it was created. When every one of those scopes is a Compliance API scope, the key is also called a Compliance Access Key.

Such a key is administered in claude.ai. The API settings page (**API** under **Organization settings**) has a **Keys** section, where the **Scopes** column lists what each key holds and where the key can be deleted. The other key type that calls the Compliance API, the Console Admin API key, is listed and deleted in the Claude Console at `platform.claude.com/keys/admin-keys`, and it has no selectable scopes.

A Compliance Access Key does not expire on its own, so it keeps working until someone deletes it. Deletion is abrupt for both key types: it takes effect on the next request, with no grace period in which an integration could finish its work.

That abruptness sets the order of a rotation that avoids an outage. First, a new key is created with the same scopes. Second, the integration is updated to use it. Third, the team verifies that the integration succeeds with the new key. Only then is the old key deleted.

An integration that pages through results doesn't need to start over after the swap. Pagination cursors, the stored markers of a position in a result list, are scoped to the organization and not to the key, so a cursor saved under the old key remains valid under the new one.